Rubber-stamping removes the value of a pause. When Claude Managed Agents (beta) holds a tool call for approval, each held call should be reviewed before it gets a yes. If your client code approves all of them automatically and no person ever sees them, the tool behaves as though its permission policy were `always_allow`, whichever policy caused the pause.